# Code review: a CI step that runs Claude Code's ultrareview

A developer proposed a CI step that checks out the branch of an outside contributor's pull request and then runs ultrareview, the research-preview cloud code review in Claude Code:

```bash
claude ultrareview 1234
```

**Comment 1: this fails in an untrusted folder.** A CI job gives the subcommand no way to ask whether the folder should be trusted. Unable to ask, it exits with `Error: Workspace not trusted`. Sending the output to a file has the same effect.

**Comment 2: add the flag, after the PR number.** On Claude Code v2.1.309 or later, `--trust-workspace` grants trust for that run only. The flag takes no value, which is why the number comes first:

```bash
claude ultrareview 1234 --trust-workspace
```

**Comment 3: don't run it from the contributor's branch.** Trusting a folder allows git and Claude Code to run programs named in that folder's git configuration and project settings, so the flag belongs only on code you trust. Check out a branch you trust and pass the PR number from there. A `github.com` pull request is cloned in the cloud, so the job has no need for the contributor's branch.

**Comment 4: budget for it.** Each ultrareview costs roughly $5 to $25 after any free runs (three one-time runs on Pro, Max, and Ultra; none on Team and Enterprise), whereas a local `/code-review` counts toward normal usage. Running the subcommand is itself consent to the billing and terms prompt, so the job won't pause to confirm. It needs claude.ai authentication, and usage credits must be on for paid reviews.